`workspaceVmIpv6Enabled` gives the workspace VM in Claude Desktop on 3P an IPv6 address, but it is not a network access control. The key `allowedEgressHosts` still decides which hosts Claude's tools can reach. It does so by name, over either IPv4 or IPv6, and it does not accept IPv6 addresses as entries. Administrators should make sure their network filters the allowed hosts over IPv6 the way they intend.